A pest-control company gives each regional office its own API key for a tool that turns technicians' field notes into customer reports. The lead developer has been emailing every office to ask which Claude model its copy calls, and half the replies are guesses.

Claude Console can answer from actual API usage. To check for deprecated models, meaning ones that still function but are no longer recommended:

1. Go to the Usage page at https://platform.claude.com/spending/api-usage.
2. Click **Export**.
3. Review the downloaded CSV, which breaks usage down by API key and by model.

Because each office has a separate key, the CSV shows which offices still send requests to a deprecated model. The developer can then decide which copies to update first, ahead of the retirement date, after which requests to that model fail.